**Checks that do not depend on memory**

Telling Claude Code to run the tests works only on the occasions when you think of saying it. For hands-off work, the tests, the linter and the type checker should execute each time, including the times when the request slips your mind. That consistency comes from wiring the checks as hooks, such as a stop hook for tests and a post-tool-use hook for linting and type checking, since a hook triggers on each run unprompted.